**Moving a declared marketplace to another source**

You may want Claude Code to take a plugin marketplace from a new source while settings still declare the old one. The add is refused until the declaration changes, so update or delete it and then repeat the add. A declaration in managed settings is a matter for your administrator, so raise it with them. The declaration in question is the marketplace's entry under `extraKnownMarketplaces`.